**Matching Claude's published DeepSearchQA and BrowseComp scores**

Third-party evaluations of Claude's agentic search often come in below the model-card numbers because of how the harness is configured. A team that wants to match those numbers can do so on the public Messages API. One Python configuration, applied to all of DeepSearchQA-900 and all of BrowseComp-1266, is stated to reproduce the published model-card scores. That configuration appears in the Claude Cookbook notebook titled "Reproduce Claude's agentic search benchmark scores in the Messages API", dated June 25, 2026, which needs Python 3.11+ and `anthropic >= 0.111.0`.